**Q: I just started at a freight forwarding company, and a colleague mentioned CargoAi for Claude. I assumed it was only a shipment tracker. Is that right?**

Tracking is only part of it. CargoAi's listing in the Claude marketplace describes it as an AI-powered freight agent that helps forwarders with two things: getting instant quotes and monitoring shipments. The listing claims that it makes this work faster and involves less friction. It also invites users to "Bring your CargoMart operations into the conversation", meaning the conversation you are having with Claude. So, by the listing's own description, CargoAi covers quoting and CargoMart operations as well as shipment monitoring, and freight forwarders are the audience it names.